A number theorist worries that when an AI system attacks one conjecture for hours, a wrong idea from the first attempt will linger in a helper's conversation and shape every later attempt. She wants to know whether the helpers start clean.

In `/math-proof:siege`, the multi-agent skill of the math-proof plugin for Claude Code, they do. The main Claude session acts only as orchestrator. A judge writes questions each round and workers answer them, and the skill tells the orchestrator to launch every judge step and every worker as a new subagent through the Agent tool. It must set `subagent_type` explicitly and never omit it. The instruction also closes the other routes: "Never reuse, resume or send a message to an earlier subagent." A worker therefore begins with its own question and the problem statement, and a re-run of an unanswered question goes to a fresh worker too.